# Comparing responses from the Claude Tag Bundle Targets endpoints

A Bundle Target is the Claude platform's representation of a Claude Tag Bundle's attachment to a Slack channel or Slack workspace. The beta organization API handles repeated calls and out-of-scope destinations differently from one endpoint to the next.

| Situation | Request | Result |
|---|---|---|
| The Bundle is already attached to that channel or workspace | `POST /v1/organizations/claude_tag/bundles/{bundle_id}/targets` | The existing Bundle Target |
| The destination is a group direct message | `POST /v1/organizations/claude_tag/bundles/{bundle_id}/targets` | 400 |
| The detach has already been done | `DELETE /v1/organizations/claude_tag/bundles/{bundle_id}/targets/{target_id}` | 404 |

**Repeating a call.** Attach Bundle and Detach Bundle behave in contrasting ways on a second try. An attach to a place where the Bundle already sits gives back the Bundle Target that is there. Detach Bundle, which removes a Bundle from a Slack channel or workspace, responds to a repeat with 404.

**Destinations outside the normal range.** Two cases look alike but surface differently. A Slack group direct message takes no Bundle at all, so Attach Bundle rejects it with 400. A Bundle attached to something other than a channel or workspace that the organization owns has no Bundle Target for that attachment, so it is absent from the list.

That list comes from List Bundle Targets, `GET /v1/organizations/claude_tag/bundles/{bundle_id}/targets`. It covers the organization's own Slack channels and workspaces that the Bundle is attached to, and it sorts them newest first by `created_at`.